# Worked example: setting an Anthropic PHP SDK version floor for a multi-workspace service

A PHP service uses one credential across several workspaces, manages user profiles and calls Claude. Each requirement maps to the Anthropic PHP SDK release that introduced it.

The first requirement is a user profile list sorted by name. Version 0.45.0 (2026-08-31) added `order_by=name`, so the floor starts there.

Next, the service calls `claude-fable-5-1`. Support for it and for `claude-mythos-5-1` came in 0.46.0 (2026-09-01).

The shared credential raises the floor to 0.47.0 (2026-09-04), which added a `workspace_id` request option for multi-workspace credentials. That release also added Claude Tag category and user breakdowns to usage reports and raised the Managed Agents vault refresh token limit to 8192 characters.

Profiles must carry `external_user_details`, which 0.48.0 (2026-09-10) added along with the `user-profiles-2026-09-04` beta value.

Finally, the profile code wants a `workspace_id` parameter on the user profiles methods. This is a separate change from the 0.47.0 request option of the same name, and it arrived in 0.49.0 (2026-09-15).

The floor is therefore 0.49.0. That version also includes `url_sources` on the web fetch tool and two beta additions: the `compaction` parameter with signed compaction blocks, and `thinking_mismatch_allowed` entries in `input_transformations`.

A different model would change the result. Support for `claude-opus-5-5` was added in 0.51.0 (2026-09-22), and support for `claude-sonnet-5-5` in 0.52.0 (2026-09-28).